A valuation analyst needs the token prices that TRES Finance applied across a full week and hopes to get them in one file. One file will not cover it. The Asset Fiat Values report (API type `DAILY_ASSET_PRICING`, category Reference Reports) spans a single 24-hour period with hourly granularity, according to the tres-report-advisor report catalog in the TRES Finance plugin for Claude Code. For multi-day pricing, the catalog says to generate multiple exports, so her week takes several.

Every export has one raw_data tab with the same 9 columns: Asset Class, Asset Name, Asset Symbol, Asset Address, Platform, Price, Currency, Price Source and Datetime.